**Comparing UST's Three Claude-Based Industry Offerings**

UST, a company that builds and runs technology for clients, uses Claude in offerings for healthcare, telecom, and banking. The UST case study on claude.com describes one offering in each field.

| Offering | Industry | How Claude is used |
|---|---|---|
| UST CarePath | Healthcare | Turns scattered claims and care data into clear next steps |
| UST IntelliOps | Telecom | Predicts cellular network failures and cuts alert noise for operations teams |
| UST FinX | Banking | Claude-powered agents are embedded directly into bank operations |

The three differ in the kind of task that Claude takes on. CarePath starts from claims and care data that is scattered, and its output is a set of next steps. IntelliOps serves operations teams in two ways, by anticipating failures in cellular networks and by reducing the noise in their alerts. FinX places agents inside a bank's operations, where they cover intelligent case handling, servicing automation, and decision support.

Oversight is what the offerings have in common. In each of the three industries, UST pairs Claude with human approval steps and audit controls. For CarePath, the case study also says where the approval falls: a human approves before any member-facing recommendation.